Web search, code execution and session usage charges show up on rows of their own in a Claude Platform cost report, labeled `web_search`, `code_execution` and `session_usage` under `cost_type`. Someone asking how spend divides between cached and uncached input groups the report by `token_type`. Someone asking what portion already runs as batches adds `service_tier`, an option that a Claude Enterprise organization lacks. All three readings come from the Usage and Cost Analytics API endpoint `GET /v1/organizations/analytics/cost`.